**Delete Plugin endpoint (Claude API, Plugins API)**

Delete Plugin is the Plugins API operation served at `DELETE /v1/organizations/plugins/{plugin_id}`. Calling it removes the named Plugin permanently, together with every version that the Plugin holds. The outcome is the same as when an administrator deletes that Plugin in claude.ai. It works only on Plugins in a `manual` marketplace. The Plugins API is limited to Claude Enterprise organizations; Claude Platform (Claude Console) organizations and organizations with HIPAA readiness enabled cannot use it.